In a restaurant ordering bot, every request to the Claude API carries the beta header `fine-grained-tool-streaming-2025-05-14`, added by a shared client wrapper. The developer likes how the `draft_menu` tool streams quickly, but wants the `place_order` arguments checked by the server before they arrive.

That header switches on fine-grained tool streaming, which sends tool input unbuffered and unvalidated, for the tools that leave `eager_input_streaming` unset. Both tools currently do. Setting the field to an explicit `false` on `place_order` keeps standard buffered streaming for that tool, even while the wrapper still sends the header.

The per-tool field is the replacement for the header. The developer can therefore also drop the header and set `eager_input_streaming` to `true` on `draft_menu` alone. Without the header, a tool that omits the field is buffered. For `draft_menu`, the client must still handle partial or invalid JSON.